Sofia added only the Model Context Protocol (MCP) Kotlin SDK to her Gradle file, then pasted in the Kotlin weather server tutorial's code for calling the National Weather Service API. She wanted to know which other libraries that project expects.

Besides the SDK, the tutorial depends on three Ktor artifacts at version 3.2.3 and on `slf4j-simple` at version 2.0.17:

```kotlin
val mcpVersion = "0.16.0"
val ktorVersion = "3.2.3"
val slf4jVersion = "2.0.17"

dependencies {
    implementation("io.modelcontextprotocol:kotlin-sdk:$mcpVersion")
    implementation("io.ktor:ktor-client-content-negotiation:$ktorVersion")
    implementation("io.ktor:ktor-serialization-kotlinx-json:$ktorVersion")
    implementation("io.ktor:ktor-client-cio:$ktorVersion")
    implementation("org.slf4j:slf4j-simple:$slf4jVersion")
}
```

The Ktor artifacts are `ktor-client-content-negotiation`, `ktor-serialization-kotlinx-json` and `ktor-client-cio`, all in the `io.ktor` group. This block goes in `build.gradle.kts`, where `mavenCentral()` is the repository. Sofia adds the four missing lines and runs `./gradlew build` to check the setup.